**What is `incomplete_content` for, and does the next request need it?**

*First week with Claude's Resumable Messages beta. My paused response has a field called `incomplete_content`, sometimes filled and sometimes empty. Am I supposed to pass it along?*

No. The field is for information only: you can ignore it when you resume, and you must not send its items back in `messages`.

It shows what was in progress when the response stopped at `max_tokens` or the server timeout. The list presents the unfinished block from its start, as an item whose type is `incomplete_` followed by the block's type, so a text block cut off midway appears as `incomplete_text`. The list is empty when the stop fell between blocks, since nothing was half-written at that moment.